**How to look up a phone number endpoint with the Zoom plugin's reference**

These steps use the Zoom plugin kept under `partner-built/zoom-plugin` in Anthropic's `anthropics/knowledge-work-plugins` GitHub repository. The sample task is to find and update one phone number through the Zoom Number Management API.

1. Open `skills/rest-api/references/number-management.md`. This file is an endpoint inventory that mirrors the official Zoom API Hub OpenAPI document, found at https://developers.zoom.us/api-hub/number-management/methods/endpoints.json.

2. Go to the Phone Numbers tag and pick the operations by method and path. Four of them share the `numbers` paths, shown here with their operation IDs:

```
GET    /number_management/numbers                   listPhoneNumbers
DELETE /number_management/numbers                   DeleteNumbers
GET    /number_management/numbers/{phoneNumberId}   getPhoneNumber
PATCH  /number_management/numbers/{phoneNumberId}   updatePhoneNumberDetail
```

The first lists phone numbers and the second deletes them. The third gets one number and the fourth updates it. The sample task calls for the PATCH, with either GET available for reading.

3. Copy path names from this inventory. Its methods and paths are generated from the official Zoom API Hub `paths` object, and it is intended for endpoint discovery. The `../examples/` folder is for orchestration patterns, and the reference says not to treat it as the canonical source of path names.

4. Check the scopes before implementing. A scope is a named OAuth permission. The reference notes that scope names are defined per operation and frequently use granular names, and it directs you to the Zoom API Hub page for each operation to find the exact ones. Look up `getPhoneNumber` and `updatePhoneNumberDetail` separately.